"Where does my code actually run, and how does it talk to the meeting?" A front-end engineer at a small event agency asks this before starting on a poll panel that participants will open inside Zoom.

The partner-built Zoom plugin in Anthropic's knowledge-work-plugins GitHub repository answers both parts in its Zoom Apps SDK skill. A Zoom App is a web app that runs inside the Zoom client, and the place where it runs is Zoom's embedded browser. Its interaction with the meeting goes through `@zoom/appssdk` capabilities.

For the engineer, this means writing the poll as a web app, expecting Zoom's embedded browser to run it, and using `@zoom/appssdk` capabilities when it interacts with the meeting. The arrangement differs from the Meeting SDK, where the developer's own website or desktop app hosts the meeting UI.